**The `limit` parameter of List Telemetry Destinations**

`limit` is an optional query parameter of the Claude API endpoint List Telemetry Destinations (`GET /v1/organizations/telemetry_destinations`). It sets how many destinations one page of results holds. The value is a number in int32 format, no lower than 1 and no higher than 1,000. A request without `limit` uses the default of 20.

```bash
curl "https://api.anthropic.com/v1/organizations/telemetry_destinations?limit=100" \
    -H 'anthropic-version: 2026-10-21' \
    -H "Authorization: Bearer $ANTHROPIC_API_KEY"
```